**1,500–3,000 tokens per page**

A range of 1,500 to 3,000 tokens is what one PDF page typically consumes as text when sent through the Claude API, with content density deciding where a page lands. That figure is the text token cost alone. The image made from the same page adds a separate image token cost, so a PDF's overall token count reflects both the amount of extracted text and the page count.